**Q: I heard admins can block people from hooking a personal account up to a work connector in Claude. True?**

Yes. With Claude's enterprise-managed authorization, an admin can require that an MCP (Model Context Protocol) connector only ever connects through the organization's identity provider (IdP). Anthropic describes two effects of that requirement. It keeps work use and personal use cleanly separated, and it prevents someone from accidentally linking a personal account to a work tool. The IdP-only rule is an option that admins can require for a connector.